**Shrinking a long conversation without losing reasoning**

Cutting down a large tool result ten turns after it was sent changes history. On Claude models with preserved thinking, Claude Haiku 5.5 and Claude Mythos 5.1 included, that invalidates the `thinking` blocks after it. The Claude API compares the conversation as the client sent it, so late reductions are safe when the server makes them, through compaction or through context editing that clears tool results or thinking. The client's own chance to truncate outputs, downscale images and count tokens in documents comes once, ahead of the first send. That practice is called sizing at ingestion.